**The `oauth` object on a remote server entry**

`oauth` configures OAuth sign-in for a remote MCP server in Claude Desktop on 3P (third-party). It belongs to `managedMcpServers` entries whose `transport` is `http` or `sse`. The setting supports three approaches: the app registers a client automatically, the organization supplies its own client ID, or the app uses an Anthropic-hosted client identity.